**Q: What causes "Invalid webhook signature" on a Zoom Team Chat bot, and where do I look to debug it?**

A mismatch between your app's Secret Token and Zoom's causes it, according to the Team Chat troubleshooting guide in the Zoom plugin of Anthropic's knowledge-work-plugins repository. Check the `ZOOM_VERIFICATION_TOKEN` value in your `.env` file against the Secret Token under Zoom Marketplace → Features → Team Chat Subscriptions, and make sure the token has no extra spaces or characters. Zoom's signature arrives in the `x-zm-signature` request header, and the guide suggests logging it next to the expected token:

```javascript
console.log('Expected token:', process.env.ZOOM_VERIFICATION_TOKEN);
console.log('Signature from Zoom:', req.headers['x-zm-signature']);
```